Runtime installs, where an agent fetches a library in the middle of its work, do not call for opening all package manager hosts. Under `limited` networking in Claude Managed Agents (beta), put the specific registry hosts the agent uses in `allowed_hosts` and keep `allow_package_managers` set to `false`. The case that does demand `true` is an environment that declares packages in its own configuration, through the setting called `packages` (in C# and Go, `Packages`).